**I cloned a new repo, ran `claude agents`, and got asked whether I trust the folder. It never used to do that. What happens if I say no?**

Claude Code exits without opening agent view, its research-preview screen for dispatching and managing background sessions. If you accept, Claude Code saves trust for that workspace and continues.

The prompt arrived in Claude Code v2.1.225. In a directory you haven't trusted, `claude agents` shows the same workspace trust dialog that `claude` shows on startup, and it does so before agent view opens. Your memory of the older behavior is right: before v2.1.225, `claude agents` opened without asking, so sessions dispatched from it ran in a directory you had never been asked to trust.